# The supersession election between MCP App widgets

When Claude calls an MCP App's tool several times in one conversation, each call produces its own widget iframe. The copies can settle among themselves which is newest by talking over a `BroadcastChannel` with an agreed name, such as `my-app-cart-supersede`. Every copy holds a key from its tool result: `createdAt`, the server's wall-clock time, kept as `orderKey`, and `seq`, a monotonic counter.

The protocol has two message types. A widget's `announce()` posts `hello` and then `born`, each carrying `instanceId`, `orderKey` and `seq`. Any sibling that hears `hello` answers with a `born` of its own.

```ts
const peers = new Map<string, { orderKey: number; seq?: number; instanceId: string }>();

function isYounger(other: { orderKey: number; seq?: number; instanceId: string }) {
  if (other.orderKey !== orderKey) return other.orderKey > orderKey!;
  if (other.seq != null && seq != null && other.seq !== seq) return other.seq > seq;
  return String(other.instanceId) > String(instanceId);
}

function recompute() {
  superseded = [...peers.values()].some(isYounger);
  render();
}

channel.onmessage = (ev) => {
  const msg = ev.data;
  if (!msg || msg.instanceId === instanceId) return;
  if (!keyFinalized) return;
  if (msg.type === "hello") {
    channel.postMessage({ type: "born", instanceId, orderKey, seq });
  }
  peers.set(msg.instanceId, msg);
  recompute();
};
```

In this TypeScript handler, three kinds of message are dropped: empty ones, ones bearing the widget's own ID, and anything that arrives before the widget's key is finalized. The last rule keeps a widget from answering with an undefined key.

Ordering goes by `createdAt` first, and the larger value is the younger instance. Equal timestamps fall to `seq`, provided both sides have one and the numbers differ. The instance ID settles what remains, which keeps the outcome deterministic. Accepted messages go into `peers` under the sender's ID, and one younger sibling in that map is enough to make `superseded` true when `render()` redraws the widget.